**Deployment run errors for archived or disabled dependencies**

The `error` object on a failed Managed Agents deployment run (beta, Claude API) has a `type` and a human-readable `message`. Six types cover dependencies that were archived or disabled:

- `environment_archived_error`: the deployment's environment was archived.
- `agent_archived_error`: the deployment's agent was archived.
- `vault_archived_error`: a vault referenced by the deployment is archived.
- `memory_store_archived_error`: a referenced memory store is archived.
- `workspace_archived_error`: the deployment's workspace was archived.
- `organization_disabled_error`: the deployment's organization is disabled.